**`code_execution_tool_result`**

`code_execution_tool_result` is the content block in a Claude Messages API (`POST /v1/messages`) response that reports the outcome of the code execution tool. Besides its `type`, it has a `tool_use_id` string and a `content` object. That object takes one of three shapes, each identified by its own `type`: `code_execution_tool_result_error` for a tool error, `code_execution_result` for output with a readable `stdout`, and `encrypted_code_execution_result` for output whose standard output is encrypted.